**A conversation on a new engineer's first day**

Mira had joined a team whose services call the Claude API from several languages, and she asked why she could find no schema for the shell tool anywhere in the repository.

"There isn't one to write," said Tom. "Bash and the text editor are Anthropic-defined tools. Their input schemas are built into the model and can't be modified, so we give a `type` and a `name` and never pass `input_schema`."

She asked which names went with which types. He wrote out the two fixed pairs:

```json
{"type": "bash_20250124", "name": "bash"}
```

```json
{"type": "text_editor_20250728", "name": "str_replace_based_edit_tool"}
```

"Python, TypeScript, Ruby and cURL send that first object exactly as it stands," he went on. "The other four languages use a typed class."

```go
anthropic.ToolUnionParam{OfBashTool20250124: &anthropic.ToolBash20250124Param{}}
```

```php
tools: [new \Anthropic\Messages\ToolBash20250124()]
```

```java
.addTool(ToolBash20250124.builder().build())
```

```csharp
Tools = [new ToolBash20250124()]
```

He pointed out that these were Go, PHP, Java and C# in that order, that the Java class lives in `com.anthropic.models.messages`, and that the C# one comes from `Anthropic.Models.Messages`.

Mira had one more idea. Her service needed an extra input field, so could she write her own definition, with its own schema, and call it `"bash"`? Tom told her not to. A custom tool that happens to carry that name is treated as a user-defined tool, meaning one described entirely by the developer's name, description and schema, and it comes without the built-in behavior of the Anthropic-defined bash tool.